A graduate student named Tobias opens his latest scoring run and finds a gap between two models that he never expected. He starts drafting theories about why one model reasons so differently, and he blocks out the rest of the week to investigate.

The audit guide in Anthropic's eval-audit-and-sweep skill, `references/audit.md` in the anthropics/cwc-workshops repository, would send him to his test code first. According to the guide, the most surprising results from an eval, meaning a suite of tasks used to score models, usually turn out to be bugs in the eval rather than facts about the model. For that reason it says an hour of auditing upfront routinely saves days of chasing phantom differences. For Tobias, that hour goes into checking the eval's tasks, harness, metrics and grader before he explains the gap.